Code that filters a Claude Managed Agents event stream for `agent.tool_use` will miss advisor consultations, in which the working model gets guidance from a stronger model mid-turn. On the primary stream, under the `managed-agents-2026-04-01` beta, a consultation looks like a thread being born and ending. It starts with `session.thread_created` and `session.thread_status_running`. The advice then arrives in the `content` of `agent.thread_message_received`, followed by `session.thread_status_idle` and finally `session.thread_status_terminated`. The agent name attached to this lifecycle is `anthropic.advisor`.